"Export CSV" is a button at the top of the Members section in organization settings on Claude Team and Enterprise plans. Admins and above can click it to download a CSV file of the organization's current member list to their device. The file contains details such as name, email address, role and seat type. It is useful for auditing membership, reconciling seat usage or maintaining an external record of the team.